`create-settings-command.md`, an example slash command in the plugin-dev toolkit of Anthropic's claude-plugins-official repository, is organized as four steps:

1. **Ask User for Preferences**: gather configuration with the AskUserQuestion tool.
2. **Parse Answers**: extract the answers from the AskUserQuestion result.
3. **Create Settings File**: use the Write tool to create `.claude/my-plugin.local.md`.
4. **Inform User**: tell the user about the new file.

The name `my-plugin` in step 3 is the example's placeholder for a Claude Code plugin's name.